**`{"role": "system"}` at the end of `messages`**

A `{"role": "system"}` entry appended to `messages` is called a mid-conversation system message. It delivers an instruction at the end of the history, in place of an edit to the top-level `system` field. Everything before it is unchanged, so the existing prompt cache entry keeps matching and the new message alone is processed as fresh input. The feature is stable in the Claude Messages API on supported models such as Claude Opus 5.6 and Claude Sonnet 5.6.

```json
{"role": "system", "content": "Keep all further answers under five sentences."}
```